Mechanics at a bike-shop franchise hand open repair chats up to head office, whose app continues them on Claude Opus 5.5 through the Claude API. Each shop has its own organization, which is what counts as an account on the Claude API. One shop's account has since lost its good standing, and the head-office developer expects that shop's chats to break.

The good-standing rule won't fail those requests. The chats contain thinking blocks, the reasoning Claude returned in earlier turns. When another account produced a block and that account is no longer in good standing, the API can drop the block. The request still succeeds, and Claude Opus 5.5 replies without the dropped reasoning. To see what happened on a given call, the developer reads `input_transformations` in the response, which lists the thinking blocks the API dropped or let through.